**Q: I saw something called Infobip Message while browsing add-ons for Claude. What is it for?**

Infobip Message is a listing in the Claude Marketplace that lets you send messages through Infobip from within Claude. It covers four channels: SMS, RCS, MMS, and Viber. The listing's own one-line summary reads "Send SMS, RCS, MMS, and Viber messages through Infobip in Claude." Infobip is the service that the messages go through, and Claude is where you work with it. The listing presents it as a way for an AI agent to send messages on those four channels, and it has an "Add to Claude" link for adding it.